Whether an organization can list its Plugins over the Claude API depends on what kind of organization it is. A Claude Enterprise organization qualifies, unless it has HIPAA readiness enabled. A Claude Platform (Claude Console) organization does not qualify at all. This availability rule covers the whole Plugins API, so it applies to List Plugins, the request `GET /v1/organizations/plugins`.